**Managing a tunnel's certificates through deprecated calls**

Adding a certificate to a tunnel, listing a tunnel's certificates, reading one or archiving one each has a Claude API operation, and each operation is labeled Deprecated. The shared base path is `/v1/organizations/tunnels/{tunnel_id}/certificates`. A `POST` there is Create Tunnel Certificate and a `GET` is List Tunnel Certificates. Appending `/{certificate_id}` to a `GET` gives Get Tunnel Certificate, while a `POST` to `/{certificate_id}/archive` is Archive Tunnel Certificate in the beta Organization reference.